# Worked example: a morning with Claude for Outlook

A consultant on a Team plan opens the Claude for Outlook add-in with unread mail waiting and a client call at 2pm.

**Sorting.** She types "What needs me?" Claude goes through her unread messages and attachments and returns three groups. One lists her action items, each explained in a single line. Another lists items Claude can handle for her review. The last is noise, which she archives in one selection.

**Clearing small replies.** The items Claude can handle include a few short acknowledgments, each shown with a proposed action. The replies get written once she asks for them, so she says "Draft replies for everything you can handle". The drafts remain unsent for her to review.

**Catching up.** One action item is a long thread with the Fernwood team. She asks "Who owes what on this thread?" Claude reads every reply and forward in the conversation and sets out what is decided, what remains open, and who owes what. She selects the citation beside one claim, and the email it came from opens in Outlook.

**Scheduling.** Next she asks, "Find 30 minutes with Dana and the Fernwood team next week". Claude checks free/busy for the people whose calendars she can see and proposes slots that respect working hours and existing holds. The invite appears in Outlook's native appointment form with attendees, subject, and agenda filled in. She reviews it and sends it herself.

**Preparing.** Finally, "Prep me for my 2pm" produces a one-page brief drawn from her last thread with each attendee and any attached documents, covering the open items and each person's most recent words.